Players of a mobile trivia game tap a hint button while a 20-second timer runs. The hints come from Claude and arrive too late to help. So far the developer has only added a loading animation.

Claude Platform's guidance on reducing latency names what to adjust: choose a model and an effort level, shape the prompt, and stream the output. For the model, Claude Haiku 5.5 (`claude-haiku-5-5`) is rated Fastest in comparative latency, ahead of Claude Sonnet 5.6 (Fast) and Claude Opus 5.6 (Moderate). For effort, the `effort` parameter steers how deeply Claude Haiku 5.5 thinks and defaults to `medium` on the Claude API. Prompt shape matters because actual latency depends on prompt length, output length and thinking effort, so a shorter prompt and a shorter hint both count. Streaming the output is the remaining step for the hint screen.